**Dynamic workflows are one level deep**

Dynamic workflows, the beta feature of Claude Managed Agents that lets an agent write programs to run many agents, restricts who may start a run of such a program. That ability belongs only to the agent on the session's primary thread. Agents that work inside a run's threads lack it, which means that one workflow run never contains another.